**What can't be combined with `max_tokens: 0`?**

*Building a helper that clones production requests into cache warm-ups. Need the full list of things to strip.*

The Claude API returns an `invalid_request_error` when `max_tokens: 0`, the setting used to pre-warm the prompt cache, appears with any of these:

- `stream: true`
- `thinking.type: "enabled"` (extended thinking)
- `output_config.format`
- `tool_choice` of `{"type":"tool"}`
- `tool_choice` of `{"type":"any"}`

It is also rejected inside a Message Batches request, so your helper has to send the warm-up outside a batch. Be selective when stripping fields: for adaptive-thinking traffic, keep the `thinking` and `effort` values as they are in production, since both are rendered into the prompt.